Activity for an organization's chat projects is served at GET `/v1/organizations/analytics/apps/chat/projects`. In the Anthropic Go SDK, the items are `anthropic.AnalyticsProjectActivity` values returned in a `*pagination.PageCursor` page, and the query type is `anthropic.OrganizationAnalyticsAppChatProjectListParams`. The method does not hang directly off `Analytics`. It is nested under `Apps` and then `Chat`, giving the full name `client.Organization.Analytics.Apps.Chat.Projects.List`.

```go
// client is the SDK client, ctx is a context.Context
var query anthropic.OrganizationAnalyticsAppChatProjectListParams
page, err := client.Organization.Analytics.Apps.Chat.Projects.List(ctx, query)
```